**Q: Our Claude Fable 5.1 calls succeed, yet the response lists a run of `thinking_mismatch_allowed` items. If it's allowed, what actually happened?**

Those entries in `input_transformations` (returned under the beta header `thinking-binding-controls-2026-08-01`) mean that a thinking block failed the prefix check, which verifies that the conversation before the block is unchanged, on a request that got no error. This is possible on Claude Fable 5.1, for example, when `thinking.block_binding.prefix_mismatch_behavior` is left unset. The block reached the model unchanged and was billed.

Each entry has a `path` into your `messages` array, and its `reason` is always `prefix_binding_mismatch`. You see a run of them because every thinking block after the edit gets its own entry, so a single edit to an early turn can produce many.